Workers at a recruiting-software company share one job pool, and each worker holds credentials for a different workspace. When Claude stops partway through a long interview guide, any idle worker may grab the job, and the continuation succeeds only some of the time.

The company uses Resumable Messages (beta, header `resumption-2026-10-08`), in which a resumption token lets a later request continue a stopped turn. Each token has a scope: it works only for the organization and workspace that received it. The fix is to record the issuing workspace beside the token and route the job to a worker with credentials for that workspace.

On Amazon Bedrock, for both `bedrock-mantle` and `bedrock-runtime`, the AWS account stands in for the organization and workspace, so routing goes by account. A token of the `available_on_other_model` kind has one more restriction: it is bound to the platform as well.